**Q: I'm brand new to Base44 and want to start a project and configure my entities and backend functions. Which part of the Base44 plugin for Claude deals with that?**

Look at the `base44-cli` skill. It covers the base44 CLI, the command-line tool that the plugin's listing in the Claude plugin marketplace says "is used for EVERYTHING related to base44 projects". The listing names three kinds of work. Resource configuration is the first, and it applies to entities, backend functions, realtime actors and AI agents. Initialization is the second. Actions, such as resource creation, are the third. Starting your project falls under initialization, and setting up entities and backend functions falls under resource configuration.